An attacker who wants OAuth tokens from a mobile app or single-page app (SPA) has a clear path when the client secret is embedded in the app's code. Anyone can decompile or inspect the app and read a line such as:

```javascript
const CLIENT_SECRET = "abc123";
```

With the secret pulled out, the attacker intercepts the authorization code and trades it for tokens. This warning appears in the guide to PKCE (Proof Key for Code Exchange) in the OAuth skill of the Zoom plugin, kept in Anthropic's anthropics/knowledge-work-plugins repository.